**supported-features-info.json and unsupported hosts for Cowork on Windows**

`supported-features-info.json` shows exactly which support check is failing when Cowork won't run in Claude Desktop for Windows. To find it, go to Help > Troubleshooting > Show Logs in Claude Desktop. One limit to keep in mind while reviewing it: virtual machines and VDI (virtual desktop infrastructure) environments without nested virtualization aren't supported, so Cowork can't run on those hosts.